**`claude_computer_use_app_list_mode`**

`claude_computer_use_app_list_mode` (`ClaudeComputerUseAppListMode`) is a Compliance API update recording a change to which app list applies to computer use for an organization. Its values are `"allowed_apps"`, `"denied_apps"` and `"unspecified"`. Changing the mode keeps both lists. `current_value` is always set, while a null `previous_value` means no choice had been saved or the saved choice could not be read.

```json
{
  "type": "claude_computer_use_app_list_mode",
  "current_value": "allowed_apps",
  "previous_value": "denied_apps"
}
```